**Approving an agent's approach before it acts**

A CEO asking an agent to analyze three senior hires and update `hiring_decision.md` may want to see the intended steps first. The Claude Agent SDK can have the agent produce a plan and hold off on any action until the user approves it. This behavior is plan mode. In the Python chief of staff agent from the Claude Cookbook, it is switched on with one argument to `send_query()`, the function defined in `chief_of_staff_agent/agent.py`. The line ships commented out, so plan mode is off until the comment marker is removed.

```python
permission_mode="plan",  # Enable this to use planning mode
```